The HD video resolution guide in the Zoom plugin for Claude names five best practices for HD video in Zoom web SDKs. In order, they are to size the container correctly, handle window resize, check support for SharedArrayBuffer (SAB), limit concurrent HD streams, and maintain a 16:9 aspect ratio. Each practice comes with a short code sample, in JavaScript for the first four and in CSS for the last.